Typing `claude` in his Mac terminal works fine for Jonah, a graduate student, but the application he configured to connect to `claude mcp serve` fails with `spawn claude ENOENT`. That command runs Claude Code as an MCP (Model Context Protocol) server, and the error means the MCP client can't find the `claude` command. The fix is to give the client the full path to the Claude Code executable. On macOS or Linux, this shell command prints it:

```bash
which claude
```

He then puts the printed path in the `command` field of the client's configuration, in place of the bare name, and leaves the arguments unchanged:

```json
{
  "mcpServers": {
    "claude-code": {
      "type": "stdio",
      "command": "/full/path/to/claude",
      "args": ["mcp", "serve"],
      "env": {}
    }
  }
}
```